An open-source maintainer is publishing a Java plugin that lets beekeeping cooperatives run Claude over their hive-record scripts, pausing for a human when needed. Users bring their own copy of the Anthropic library, so the plugin's requirements list needs a minimum version.

The plugin relies on the `auto` permission policy of Claude Managed Agents, under which a tool call can pause for approval. In Java that policy is the class `BetaManagedAgentsAutoPolicy`, and it requires version 2.63.0 or newer of the Anthropic Java SDK. The requirements list should state that floor. A dependency such as this one clears it:

```xml
<dependency>
    <groupId>com.anthropic</groupId>
    <artifactId>anthropic-java</artifactId>
    <version>3.24.0</version>
</dependency>
```

The plugin's event loop answers each paused call, with `deny` when the run is unattended and never a blanket `allow`.